# Sequence: From Governing Law to Approver

The vendor-agreement-review skill in the commercial-legal plugin of Anthropic's claude-for-legal GitHub repository runs as numbered steps. The stretch from the end of Step 3 through Step 5 proceeds in this order.

**End of Step 3: the jurisdiction delta check.** Claude looks at clauses whose enforceability depends on governing law, and each item is marked `[jurisdiction — verify]`. By the skill's account, California makes non-solicits and non-competes unenforceable (Bus. & Prof. Code §16600), many EU jurisdictions restrict them, and other places enforce them with limitations. Auto-renewal clauses face specific consumer/B2B notice requirements under "CA GBL §17600-17606", NY GBL §527-a and IL 815 ILCS 601, with other states varying. The skill adds that indemnification for the indemnitee's own negligence is void in some states, and that some jurisdictions cut "perpetual" confidentiality back to a reasonable period.

**Step 4: favorable terms and gaps.** Two short lists follow. "Better than our standard" collects terms where the vendor gave more than the team would ask for, which the skill calls trade bait if something has to be given up elsewhere. "Missing entirely" collects standard provisions that are absent. The most common are assignment restrictions, audit rights (if the team wants them), force majeure and insurance requirements.

**Step 5: escalation routing.** Claude reads the escalation matrix in `~/.claude/plugins/config/claude-for-legal/commercial-legal/CLAUDE.md` and tests it against dollar value, any critical issues, and automatic-escalation triggers, of which unlimited liability and IP assignment are examples. The resulting "Approval routing" block names the required approver with a reason and any business owner sign-off on a commercial term. It closes by recommending one next step: sending redlines to the counterparty, escalating to the GC before responding, or getting business input on a commercial term before legal responds.